**How to fetch one Managed Agents deployment with curl**

These steps retrieve a deployment, which is a configured instance of an agent, from the Managed Agents beta of the Claude API at `api.anthropic.com`.

**1. Have the deployment's ID ready.** The Get Deployment endpoint has exactly one path parameter, `deployment_id`. It is a string and the unique identifier of the deployment; an ID looks like `depl_011CZkZcDH3vPqd7xnEfwTai`. Put it in the shell variable `DEPLOYMENT_ID`, and put your API key in `ANTHROPIC_API_KEY`.

**2. Build the path.** The method is GET and the route is `/v1/deployments/{deployment_id}`, with your ID in place of the braces. One request retrieves one deployment.

**3. Choose the headers.** Three optional headers are accepted:

| Header | Type |
|---|---|
| `anthropic-version` | string |
| `anthropic-beta` | array of AnthropicBeta values |
| `anthropic-workspace-id` | string |

The command below sends the first two, with the version set to `2026-10-21` and the beta set to `managed-agents-2026-04-01`.

**4. Send the request.** The API key travels as a bearer token in the `Authorization` header:

```bash
curl https://api.anthropic.com/v1/deployments/$DEPLOYMENT_ID \
    -H 'anthropic-version: 2026-10-21' \
    -H 'anthropic-beta: managed-agents-2026-04-01' \
    -H "Authorization: Bearer $ANTHROPIC_API_KEY"
```

The `Authorization` header is written in double quotes so that the shell expands `$ANTHROPIC_API_KEY`. The two fixed headers contain no variables and sit in single quotes. A successful call answers with status 200 and the deployment as JSON.